**Pull request description: stop trusting `parsed_output` blindly (TypeScript SDK)**

*Context.* Our recipe importer calls `client.messages.parse()` with a Zod schema on Claude Sonnet 5.6, using Claude API structured outputs. It assumed that any call without an API error yields a recipe object. This change removes that assumption.

*What was wrong.* On Claude Sonnet 5.6 and Claude Opus 5.6, output that never matches the schema ends with `stop_reason: "schema_enforcement_failed"` on an HTTP 200. The SDKs raise no API error for it and do not retry, so our API-error handler never fired. In a batch the same request would be listed as `succeeded`.

*How `messages.parse()` shows the problem.* There are two forms, and they are the same in Python and TypeScript. Cut-short JSON makes the method raise an error. Empty `content` makes `parsed_output` null. The call now sits in a `try` block that handles the first form, and this function handles the second:

```typescript
function recipeOrNull(message) {
  if (message.stop_reason !== "end_turn") return null;
  if (message.parsed_output === null) return null;
  return message.parsed_output;
}
```

*Token limit.* Long recipes produce about 1,500 tokens of JSON, and `max_tokens` was set to 1,600. It is now 3,000. Output that isn't returned can count toward the limit, so the guideline is to allow about twice the expected output. A response that ends with `stop_reason: "max_tokens"` may be incomplete, and the remedy is to increase `max_tokens` further.

*Reviewer checklist.* Please confirm that callers handle a null result and that the caught error is logged.